**Decision guide: edge cases in the weekly-prep-brief skill**

The briefing guide for the weekly-prep-brief skill, part of the partner-built Common Room plugin in Anthropic's knowledge-work-plugins repository, names five edge cases and tells Claude what to do in each when it builds a rep's weekly meeting brief.

**Does Common Room have no data on the account?** Claude notes the absence explicitly, runs external web research, and recommends that the rep check with their team for offline context.

**Does the rep have multiple meetings with the same company?** Claude researches the account once and shares that research across the meetings. The meetings are then differentiated by their attendees and objectives.

**Does the week contain 7 or more meetings?** Claude asks a question with two options: prioritize full research for specific accounts, or run abbreviated prep for all of them. The default is full research for strategic accounts.

**Is the meeting on the same day?** Claude skips confirmation and produces a compressed version made of a company snapshot, the top signals and 1-2 talking points. That version is marked "[Quick Prep]".

**Has the meeting been cancelled?** Claude excludes it silently. A meeting whose status is unclear is treated differently: it stays in the brief with the note "[Status unclear — confirm this meeting is still on.]"

The cases differ in how much Claude involves the rep. A heavy week prompts a question, missing data prompts an explicit note and a recommendation, and an uncertain meeting carries a request to confirm. A same-day meeting goes ahead without confirmation, and a cancelled one is dropped without comment.